Two backend teams at a parking garage operator, one writing Go and one writing Java, are deciding who will host the function that tells an agent the status of a permit order. The agent must also keep its built-in tools.

With a self-hosted sandbox in Claude Managed Agents (beta), such a function is a custom tool, and its implementation is registered on `EnvironmentWorker`, the prebuilt SDK worker. Only the Python, TypeScript and Go SDKs have that worker, which points to the Go team.

Registration goes through a factory: `ToolsFunc` in Go and `tools` in the other two SDKs. The custom tool is passed alongside the built-in toolset. In Python, where `get_order_status` is the custom tool and `beta_agent_toolset_20260401` supplies the built-in set, the argument reads:

```python
tools=lambda env: [*beta_agent_toolset_20260401(env), get_order_status]
```

The tool must also be declared on the agent under the same name.